An IP associate has spotted a hole in a software contractor's ownership clause and needs to write it up so a partner can act quickly and the right person signs off.

The `ip-clause-review` skill in Anthropic's claude-for-legal `ip-legal` plugin gives Claude a fixed block for this, headed "⚠️ ASSIGNMENT GAP", at the top of the memo. It names the section and the specific issue, for example "no moral rights waiver and governing law is France". It then states the risk:

```markdown
**Risk:** This is the kind of gap that surfaces in M&A diligence years later.
The counterparty (or a successor) may have residual rights in work product we
thought we owned.
```

A proposed redline with specific replacement language follows. The block closes by escalating to the approver named in the practice profile, the team's configuration file at `~/.claude/plugins/config/claude-for-legal/ip-legal/CLAUDE.md`.